A gardening-advice chatbot rebuilds each request from a template, so its retry after a refusal has JSON keys in a new order. The retry on another Claude model is rejected with a 400 error, and the developer blames the serializer:

```text
fallback_credit_token: request body (including render-shaping fields such as tool_choice/thinking) does not match the original refused request
```

The serializer isn't at fault. Fallback credit (beta, `fallback-credit-2026-07-01`), which lets a refused request be retried elsewhere without paying to cache it twice, ignores key order and whitespace when it compares requests. The way to find the real difference is to log four things: the refused body, the retry body, and the `anthropic-beta` header of each. Then compare them. A beta present on only one request can produce this same message, and so can code that removed thinking blocks.